At Ingrid's recruiting agency, a contract has sat unsigned for a week and a client complaint went unnoticed. She wants the people side of the business in her overview, too.

The business-pulse skill, from Anthropic's small-business plugin, reads these sources for its one-page brief. HubSpot gives pipeline by stage, deals moved or closed, deals gone cold and new leads. Google Calendar gives key meetings, deadlines and events this week and in the next 7 days. Gmail or Microsoft 365 gives threads flagged urgent, customer complaints and time-sensitive requests. Slack or Teams gives urgent internal signals, and RingEx Chat, if connected, gives the same read.

If connected, Zoho Desk adds open tickets and escalations. DocuSign, if connected, adds unsigned envelopes, flagged once they are more than a few days old, because they are money waiting on a signature.